**Trademark infringement template (claim-chart skill, claude-for-legal)**

The trademark infringement template in the claim-chart skill of the litigation-legal plugin, part of Anthropic's claude-for-legal GitHub repository, covers Lanham Act § 32 / § 43(a) and cites 15 U.S.C. §§ 1114, 1125(a). Its three baseline elements are the plaintiff's ownership of a valid, protectable mark, the defendant's use in commerce of a similar mark, and likelihood of confusion among relevant consumers. Registration aids the first element but is not required for § 43(a). The template cautions that the multi-factor confusion test varies by circuit (Sleekcraft, Polaroid, du Pont, etc.), and it sends patent infringement to the skill's patent mode.